# Decision Guide: Is US-Only Inference the Right Control?

Organizations on a usage-based Claude Enterprise plan can turn on US-only inference, which keeps the model processing behind Claude's responses on US servers. Whether it fits depends on what the organization wants to control.

**If the goal is to keep model processing in the United States,** this is the matching setting. Weigh it against the price: usage on Claude Opus 4.6, Claude Sonnet 4.6, and later models costs 1.1x standard API rates while it is on. Claude Opus 4.5, Claude Sonnet 4.5, Claude Haiku 4.5, and earlier models stay at the standard rate.

**If the location of inference does not matter,** the setting can stay off. Requests may then be routed to servers in other regions for speed and availability, and the 1.1x rate does not come into play.

**If the goal concerns where data is stored,** the setting does not help. Storage location and inference location are separate matters, and US-only inference controls only the second.

**If the goal concerns a connected service,** the setting does not reach it either. Slack, Google Drive, and other third-party services that Claude works with process data on their own infrastructure, which may be outside the United States whether the toggle is on or off.

**If the goal concerns requests to the Claude API,** look at the data residency topic in the Claude API Docs, which describes inference location options there. The US-only inference toggle applies to the Claude Enterprise organization.